An IT administrator at a publishing house, Tomasz, has a script that looks up one of his organization's machine identities in the Claude API. He supplied his Admin API key as the credential, and the lookup is not accepted, even though the ID is correct.

The credential type is the problem. His script calls Get Service Account, `GET /v1/organizations/service_accounts/{service_account_id}`, which retrieves a service account (a named non-human identity in the organization) by ID. This endpoint requires an OAuth access token carrying the `org:admin` scope, and Admin API keys are not accepted.

Tomasz can get a suitable token by running:

```bash
ant auth login --scope org:admin
```

A workload identity federation rule is the other way to obtain one. His script then sends that OAuth token in the `Authorization: Bearer` header in place of the Admin API key.